**Looking up models from TypeScript**

Information about one known model is fetched with GET /v1/models/{model_id} and arrives as a `ModelInfo`; in Anthropic's TypeScript SDK that request is made by `client.models.retrieve`. When the goal is a listing of models instead, the request is GET /v1/models, the result type is `ModelInfosPage`, and the method to call is `client.models.list`.

```ts
// GET /v1/models/{model_id}
client.models.retrieve(modelID, { ...params })
// GET /v1/models
client.models.list({ ...params })
```